**Tokens and the SDK Secret in a Zoom Cobrowse SDK integration**

Each side of a Zoom Cobrowse SDK session, customer and agent, obtains a JWT, a signed token, from the developer's server. The zoom-cobrowse-sdk skill in the partner-built Zoom plugin (GitHub repository anthropics/knowledge-work-plugins) treats the location of the signing as critical. The SDK Key may be exposed, as it is embedded in the CDN URL. The SDK Secret must stay on the server, where it signs JWTs. According to the skill, developers often put the secret into frontend code accidentally, and it contrasts the mistake with the fix:

```javascript
// ❌ WRONG - Secret exposed in frontend
const jwt = signJWT(payload, 'YOUR_SDK_SECRET');

// ✅ CORRECT - Secret stays on server
const response = await fetch('/api/token', {
  method: 'POST',
  body: JSON.stringify({ role: 1, userId, userName })
});
const { token } = await response.json();
```

The two roles use their tokens differently. On the customer page, after the CDN script has loaded `ZoomCobrowseSDK` and `ZoomCobrowseSDK.init(settings, callback)` has run, a role_type=1 JWT is handed to `session.start({ sdkToken })`. The `pincode_updated` event then supplies the 6-digit PIN for the customer to share, and `agent_joined` fires once the agent arrives.

On the agent page, the POST to the developer's token service carries `role: 2` together with `userId` and `userName`. The returned token becomes part of a URL that loads the Zoom agent portal in an iframe:

```javascript
iframe.src = `https://us01-zcb.zoom.us/sdkapi/zcb/frame-templates/desk?access_token=${token}`;
```

In both cases the browser fetches a finished token, and the signing happens on the server.